An MCP App is interactive UI that a developer's MCP (Model Context Protocol) server renders inside a Claude conversation. An interactive chart and an interactive map are typical examples. The app is written with the MCP Apps SDK and forms part of the developer's own MCP server, so it suits developers who already have such a server, or are building one, and want it to show UI in Claude.